A wrong server URL or scope can't be edited in place on the credential that lets a Claude Managed Agents agent call an MCP server as itself; the fix is to replace the credential. Immutability covers `mcp_server_url`, which holds the `https` URL declared on the agent, and the optional `scope` and `aud_tenant` fields. These fields belong to credentials created with `"type": "wag"`, short for workload authorization grants, a by-request beta on the Claude API.